**Guard this pair of credentials yourself**

Anyone holding a particular pair of credentials could pass as the proxy of your MCP tunnel and read the payloads of Model Context Protocol (MCP) requests. Under the shared responsibility model for MCP tunnels, a Claude Platform research preview, keeping them safe is assigned to your organization and not to Anthropic. Handle each as a high-value secret. The pair is the tunnel token together with any one of your TLS private keys.